Amazon Bedrock, Vertex AI and Microsoft Foundry traffic is not listed in the documentation for the Usage and Cost Analytics API, so coverage of those platforms should not be taken for granted. For code that targets one of them, the first check is whether that traffic appears in an organization whose reports the developer holds a credential for. When it does not, the profile can be built from the `usage` objects that the application has logged or from the platform's own billing view.